**A default report format that Claude may reshape**

Different analyses can call for different report sections, so an Agent Skill on Claude Platform may want to suggest a format without locking it. The author introduces the outline with wording like "Here is a sensible default format, but use your best judgment based on the analysis." Open-ended placeholders go inside it, such as "[Adapt sections based on what you discover]" or "[Tailor to the specific context]," and a closing line permits adjusting sections for the analysis type. Written this way, the Skill uses the template pattern as flexible guidance, the option meant for output that benefits from adaptation.